The `cold-start-interview` skill of the `regulatory-legal` plugin (anthropics/claude-for-legal) sets a rule for probing integrations. It tells Claude to report ✓ only if an MCP tool call actually succeeded. A connector that is configured but untested is to be marked ⚪, with a one-line how-to for confirming it. The skill forbids giving a ✓ on the basis of `.mcp.json` declarations alone, because that "misleads users into thinking something is wired up when it isn't."